# How to handle a failed sign-in report for Claude for Microsoft 365

These steps are for admins whose members sign in to the Claude add-in for Excel, PowerPoint, Word, or Outlook with settings from the Enterprise Admin Console.

**1. Get a screenshot.** The wording on the member's screen identifies the problem. Note whether it comes from the browser page or from the add-in.

**2. If it shows the browser, check the account line.** The page should read "Authorizing for" with your organization's name. A different organization's name, or "Signed in as" in that spot, means the browser is signed in to another Claude organization or a personal account. Have the member select "Switch organization", pick yours, and only then select "Authorize". A member who already authorized starts sign-in from the beginning, logging out first if the add-in is connected. Logging out permanently deletes saved Outlook conversations and writing style. When your organization isn't available to switch to, invite or provision the member's work account.

**3. Look for "We couldn't verify your browser".** The browser check on claude.ai was unable to finish. Allow `hcaptcha.com` and `*.hcaptcha.com` on your network.

**4. If the add-in says "Connection failed", turn to the provider.** Your settings arrived, but the add-in can't connect to your provider. Ask the member to select "Copy error details" and send you the text, then look the error up in the troubleshooting guidance for third-party platforms. With a gateway, check CORS as well. "Go back" lets the member enter another credential.

**5. Retest.** Once the fix is in place, ask the member to select "Try again" or to sign in again.